**Q: We're moving our Claude Managed Agents toolset from `always_ask` to `auto`. I plan to delete the confirmation branch from our PHP loop. Any objection?**

Keep that branch. The `auto` permission policy can reach no determination on a particular tool call. When that happens the call pauses with evaluated permission `ask`, exactly as it would under `always_ask`, and the session waits for your client. In the Anthropic PHP SDK (beta Managed Agents), the condition you already have catches both cases:

```php
if (in_array($event->type, ['agent.tool_use', 'agent.mcp_tool_use'], true)
    && $event->evaluatedPermission === 'ask') {
    // always_ask, or auto with no determination: send 'allow' or 'deny'
}
```

If nobody is watching the run, answer `deny`. Never reply `allow` to every paused call.